**I only got part of our user list, and later my loop hit a 410. How is paging supposed to work on Claude's per-user usage report?**

The legacy Claude Enterprise endpoint `GET /v1/organizations/analytics/user_usage_report` (Get Per-User Token Usage) uses cursors. When a response has `"has_more": true`, take its `next_page` value and send it as the `page` parameter, leaving every other parameter unchanged. Stop when `has_more` is false, at which point `next_page` is null.

The HTTP 410 means your cursor expired. That can happen after the underlying data refreshes, which is typically every 4 hours. You can't resume from an expired cursor, so restart pagination from the first page. Treat the cursor as an opaque string and pass it back as received.